**Workflows started by a click, a menu choice or a slash command**

When a person clicks a button, picks a menu option or types a slash command and a predefined workflow begins, the trigger came directly from that person. Claude did not choose the moment, and neither did the application's code. Among the three core primitives of a Model Context Protocol (MCP) server, the one that works through such direct actions is the prompt, so prompts are described as user-controlled.